Slow outliers are the tasks in a Claude API application that take much longer than the typical one. When they are the complaint, the work begins with finding out why those particular tasks are slow, ahead of choosing any fix. The typical wait and the slow tail respond to different levers, meaning different latency changes, so a change picked for one may not be the right change for the other.